Reachability is the component of the lead-finder skill in Anthropic's Small Business plugin that measures how directly the owner can get in front of a prospect's decision-maker. It contributes 20% of the lead score. A shared customer or mutual connection who would make an introduction scores 10. A named decision-maker with a verified direct contact scores 8, and one whose contact is inferred but unverified scores 6. A named person who is not the decision-maker scores 4, a general company contact alone scores 3, and no contact route found scores 1.